**Test plan: progress updates and user messages in a Python async tool loop**

*Under test.* A Python agent on the Claude Messages API, extended from the sample async tool loop. Slow calls get a `tool_result` with `status` `"running"`, followed later by the outcome. The extension adds progress updates (new output from an unfinished call) and further user messages. A "hold" is the period when Claude has called this tool and the application hasn't answered:

```python
{"type": "wait_20261101", "name": "wait", "max_wait_seconds": MAX_WAIT_SECONDS}
```

**Case 1: skipped update.** Arrange for the loop to skip a progress update. Expect zero requests for it, and expect its output to be retained by the application.

**Case 2: output arrives during a hold.** Record the order of operations. The skip decision must run after `add_response`, which stores Claude's response. `last_results` tracks the results in the last message while no response follows it. Until the held response is stored, it still lists the earlier results, so a decision made sooner reads out-of-date state.

**Case 3: the user types during a hold.** The wait must stop when the message arrives, without running on until a call finishes or the time limit passes.

**Case 4: the user types after Claude ends its turn.** With a call still running, the loop's idle wait must stop in the same way.

**Case 5: results and text together.** Make a late result and a user message ready at once. `add_results`, which now builds each `user` message from separately stored results and text, must place the result before the text.